**How do I send an event from my channel server to Claude Code, and can I attach extra details like the request path?**

Call `mcp.notification()` on your MCP `Server` instance with the method `notifications/claude/channel`. That is how a channel, an MCP server that pushes events into a Claude Code session, delivers each event. In TypeScript with `@modelcontextprotocol/sdk`:

```ts
await mcp.notification({
  method: 'notifications/claude/channel',
  params: {
    content: body,
    meta: { path: '/', method: 'POST' },
  },
})
```

Claude sees the event as a `<channel>` tag. The `content` value becomes the body of the tag, and extra details go in `meta`, where every key turns into an attribute, as in `<channel path="/" method="POST">`. Channels are in research preview, and Team and Enterprise organizations must explicitly enable them.